HTTP error statuses 401, 403, and 404 can appear when the Claude API delivers OpenTelemetry spans to a destination, your configured OTLP endpoint. A 401 or a 403 likely comes from a wrong authentication header. A 404 suggests something else: the path in the **OTLP endpoint URL** or the **Traces endpoint URL** is probably incorrect.